During testing of a garden-design app, a developer notices that Claude Opus 5.6 offers a rough guess at how long it will take to write a planting plan. Nothing in the app's prompts mentions timing, so she searches the request options for a setting that stops it.

No such setting exists. For Claude Opus 5.6, the Claude API adds a short note to the system prompt telling the model approximately how fast it writes, and the model draws on that speed for rough time estimates. The note arrives with every request: deleting the app's system prompt doesn't remove it, because a request without a system prompt gets the note too, and no request parameter switches it off. She should treat the note as always present when she reviews the app's output.